**A teammate narrowed the paths on a Claude Tag credential, and my monitor stayed silent. It listens for credential updates. What did I miss?**

An edit that touches only `path_prefixes` records `ccr_agent_proxy_rule_updated` and no credential event, so subscribe to that type too. For a credential, the rule event holds the credential's `id` in `injected_credential_id`. It doesn't hold the text of the prefixes.

`ccr_agent_proxy_credential_updated` uses three names in `updated_fields`: `display_name`, `auth`, and `host_constraint`, which stands for `allowed_hosts`. Changing hosts records both a credential event and a rule event in the Activity Feed. With a customer-managed encryption key, or a failed check for one, `updated_fields` is empty. The Claude Tag API is in beta and available only to Claude Enterprise organizations.